**Q: I'm using the `anthropic_beta_claude_tag_slack_workspaces` data source. I assume I have to put the Claude Tag beta flag in `betas` myself, or the request won't carry it?**

No, you don't have to add it. This data source in the Anthropic Terraform provider (public beta) always sends `experimental-claude-tag-2026-10-21` in the `anthropic-beta` request header, whether or not you set anything. The optional `betas` argument, a list of strings, is for further values. Whatever you list there is sent in addition to `experimental-claude-tag-2026-10-21` and to the values in the provider's own `betas` setting. It adds to those values and does not replace them, so leaving `betas` out still sends the Claude Tag value.